**Comparing Claude Sonnet 4.6 and Claude Opus 4.8 for a DevOps agent that runs terminal commands. Is the bash tool's footprint identical on both?**

It differs. The bash tool definition adds 244 input tokens on Claude 4.6 and earlier models, and 325 on Claude 4.7 and later models and Claude Mythos Preview. The per-model tool use system prompt, which the API includes whenever any tool is present, is charged as well.

With `tool_choice` set to `auto`, Claude Sonnet 4.6 comes to 244 + 497 = 741 tokens, and Claude Opus 4.8 comes to 325 + 290 = 615 tokens. Those sums cover only the fixed part. Command output on stdout and stderr, error messages and large file contents all consume further tokens as the agent works.